**The diff says `messages[0] (user) content[0] changed at char N`, but the user typed that message once. What changed it?**

Your harness did. That `prefix_diff.py` line marks `first_message_rewritten`, a preserved-thinking break on the Claude API that often lists `system` in `sections` too. Either the opening user message carries context rebuilt from live state, such as environment details, instructions or a session date, or someone moved text out of it. Both alter the prefix that replayed `thinking` blocks are checked against.

Look for assignments to `messages[0]` after creation. Announce context once, freeze it, and append later changes as a message describing the delta. A file or stored memory that your user wouldn't expect Claude to trust goes only in a `tool_result` block.